**The new text fragment and the running total in a Ruby stream**

When a streamed reply grows to `"Hello, there"` by adding `" there"`, a program may want either the added fragment or the whole string so far. The Anthropic Ruby SDK supplies both on one event, produced for each text `content_block_delta` from the API: the fragment is in `event.text` and the running total is in `event.snapshot`. The class of that event is `Anthropic::Streaming::TextEvent`.

```ruby
# stream comes from client.messages.stream
stream.each do |event|
  puts(event.snapshot) if event.is_a?(Anthropic::Streaming::TextEvent)
end
```